**Prompt-based verdicts**

Prompt-based verdicts are the obvious way to build LLM moderation: paste the policy into a prompt and ask Claude whether the content passes. The Claude Cookbook guide "Content policy enforcement with Claude" warns that this design works in a demo and causes problems at production volume. It lists three. The same content can get different verdicts on different runs. Rejections are explained by whatever prose the model generated. A policy change amounts to an unreviewable prompt edit.